Running `ant profile activate staging` seemed to change nothing for an engineer working on an airline crew-scheduling assistant: the Claude SDK still loads the production settings.

A profile is a named configuration that the SDK and the `ant` CLI read, and the active name is resolved in a fixed order:

1. The `ANTHROPIC_PROFILE` environment variable.
2. The contents of `<config_dir>/active_config`.
3. The literal name `default`.

His command wrote `staging` into the one-line `active_config` file, which is second in line. His shell startup script exports `ANTHROPIC_PROFILE=production`, and that wins. Unsetting the variable lets the file take effect:

```bash
unset ANTHROPIC_PROFILE
ant profile activate staging
```

`ant auth login` also writes `active_config`, either when it names a profile or when the file doesn't exist yet. A complete set of federation environment variables ranks ahead of the profile named in `active_config`.